**Adding the question without touching the preloaded document**

Lucía builds a recipe-research tool for a food publisher. An editor loads a long archive, her app sends it to the Claude API early, and then the editor's question arrives. Her first draft pasted the question into the archive's text string.

The Claude Cookbook's speculative prompt caching example (May 15, 2025), where the prompt cache is warmed while the user types, keeps the two apart. In Python, it deep-copies the initial context message and appends the question as its own text block, after the block carrying `cache_control`:

```python
full_message = copy.deepcopy(initial_message)
full_message["content"].append(
    {"type": "text", "text": f"Answer the user's question: {user_question}"}
)
```

Here `initial_message` is the user message whose text block holds the archive with `"cache_control": {"type": "ephemeral"}`. Lucía then passes `messages=[full_message]`, and the original message stays unchanged.